**Limiting Claude API access to a single workload identity in a cluster**

Suppose the `inference-worker` service account in the `inference` namespace should reach the Claude API through Workload Identity Federation, while its neighbors should not. The federation rule then has to spell out both names, as in `system:serviceaccount:inference:inference-worker`. Ending the value with `*` would turn it into a prefix match: `system:serviceaccount:inference:*` admits every service account in that Kubernetes namespace. The complete, wildcard-free `system:serviceaccount:<namespace>:<name>` string goes in the rule's `subject_prefix`.